Several minutes after swapping certificate files, a developer at a car parts retailer still sees no `TLS certificate reloaded` line in the logs of the connection between Claude and the warehouse system. That line was due within 2 minutes.

For an MCP tunnel in Claude Enterprise with your own certificates, the `mcp-proxy` log points to the cause:

* If it shows `reload cert failed` with no reload after it, the proxy still serves the old certificate. He needs to correct the `tls.crt` and `tls.key` files.
* If it shows no failure and he used `mv` or `install` on Docker Compose, he creates both containers again so they start with the new files.
* If it shows no failure in any other case, the proxy didn't see the files. He checks that he wrote them to this install.

With several installs, he reads each one's log separately.